While tidying an old network configuration, a systems administrator named Oleg finds an IPv6 entry added in mid-2024 with no comment beside it. The person who wrote it has left, and Oleg wants to know whose addresses these are before he touches the line:

```
2607:6bc0::/48
```

The entry matches Anthropic, the company behind Claude. The evaluation output in the Claude Cookbook's retrieval augmented generation guide, published July 2, 2024, gave 2607:6bc0::/48 as Anthropic's IPv6 address range at that time. In the recorded run, the generated answer and the reference answer stated this range identically, and the judge, Claude 3.5 Sonnet, marked it correct. Oleg can label the line as Anthropic's IPv6 range as of July 2024. The value describes that date, so his comment should keep the date attached rather than present it as confirmed for today.